**My script treats any nonzero exit from `--app-info` as "this tool has no app." A colleague says that's sloppy. What do the exit codes in the MCP Inspector CLI mean here?**

Your colleague has a point. With `--app-info`, which checks whether a tool ships an MCP App UI, exit `0` means the tool has an app, exit `2` means it has none, and exit `5` means the tool is missing. Lumping `2` and `5` together would make a mistyped tool name look like "no app."

Probe failures work differently. An unreadable UI resource or a malformed `resourceUri` shows up in a `resourceError` field and doesn't abort the run, so a single bad tool never kills a whole listing.